**Visibility settings for Claude projects (Team and Enterprise plans)**

Visibility is a choice made while creating a project on a Claude Team or Enterprise plan. It has two options. "Keep it private" limits the project so that only you and the members you invite can view or use it. "Share with your broader organization" lets everyone in your organization view and use the project, but only where administrators have enabled this.